**Q: Round one of hill-climbing my Claude app, and the agreed goal is lower latency with quality held. What do I tell the analyzer to aim at?**

Tell it both halves. On round 1, the target is the goal agreed up front, along with the guardrail metrics that must hold, so here it is latency as the goal and quality as the guardrail. The analyzer is the subagent that reads train transcripts and proposes a change, and it is spawned fresh each round, so every brief has to state which metric that round is targeting. Each brief also includes the scope and off-limits list agreed before the loop, and the current version of the artifact being iterated on.